**Last I knew, Resumable Messages were first-party only. Have the AWS and Azure services got them, and are they generally available?**

The clouds have them, with beta status. Resumable Messages, which let one assistant turn span several requests through a resumption token, are offered for the Messages API on Amazon Bedrock, Amazon Bedrock (bedrock-runtime), Claude Platform on AWS and Microsoft Foundry (hosted on Azure). Each of the four has its own list of supported models, so check your model against your platform. Of these four, for example, only Claude Platform on AWS lists Claude Opus 5.6. Neither Bedrock offering has the feature in AWS GovCloud, and bedrock-runtime supports InvokeModel but not Converse.